Over several weeks, Nadia, a data analyst, has adjusted how Claude Code's auto mode is configured, and she has lost track of what she changed. She would like to get back to the original setup in one step.

Claude Code 2.1.212 added a command that restores the default auto-mode configuration:

```bash
claude auto-mode reset
```

The command shows a confirmation prompt before it restores the defaults, which gives Nadia a chance to stop if she ran it by mistake. When she is certain, or when she does not want to be asked, she passes `--yes` to skip the prompt:

```bash
claude auto-mode reset --yes
```

Both forms lead to the same result, the default auto-mode configuration. The only difference is whether the confirmation appears first.